A `3.0.0-alpha` release of the MCP tunnel chart in Claude Enterprise has different values and image names. For that reason, the Anthropic account team supplies the upgrade steps, and it should be contacted before creating a token or upgrading. The tunnel's ID, domain, and connectors survive the upgrade, although long calls can be cut while it happens.